**Aiera plugin: equity and filing tools**

The Aiera plugin, which the Claude marketplace lists as giving access to Aiera's financial data APIs, includes two tools for equities and two for filings.

```
find_equities
get_equity_summaries
find_filings
get_filing
```

Each pair has one `find_` tool and one `get_` tool. For equities, the pair is `find_equities` and `get_equity_summaries`. For filings, it is `find_filings` and the singular `get_filing`.